A design studio moved its daily meeting an hour later, and now Claude's morning summary in Slack arrives well before anyone needs it. The team also stopped reading the end-of-week recap. Luis, one of the designers, wonders whether he has to rebuild both jobs.

Neither job needs rebuilding. Both are Claude Tag routines, standing work that Claude runs on a schedule in a channel. Rescheduling, pausing or stopping one takes a message that names the routine and the change. For the summary, Luis writes:

```text
@Claude move the standup summary to 10am Pacific
```

For the recap, he writes:

```text
@Claude disable the Friday rollup
```

Anyone in the channel can send these messages. Naming the timezone matters because schedules run in UTC. This method covers timing and on-off changes; changing what a routine does requires stopping it and setting up a replacement.